Every week, a purchasing assistant at a small print shop has Claude look at the same three supplier websites, and he is tired of approving those familiar sites again and again.

In Claude in Chrome, the browser extension for paid plan subscribers, whether Claude asks for permission before visiting new sites depends on the user's permission mode. Users in different modes may therefore see different prompting.

The fix for his regular suppliers is a site-level permission, an approval granted for a particular website. He can grant one for each site he trusts, and Claude then works on those specific domains without repeated approvals. The grant is meant for trusted websites and covers only those domains. For any new site, his permission mode still determines whether Claude asks first.